**Q: In thesis-tracker's update log, conviction is scored on a 1-to-10 scale, isn't it?**

It is not numeric. The thesis-tracker skill in Anthropic's anthropics/financial-services repository records updated conviction as High, Medium or Low. Conviction is one of five fields logged for each new data point or development:

- **Date**: when it happened
- **Data point**: what changed, for example an earnings beat, management departure or competitor move
- **Thesis impact**: whether it strengthens, weakens or neutralizes a specific pillar, one of the thesis's supporting arguments
- **Action**: No change, Increase position, Trim or Exit
- **Updated conviction**: High, Medium or Low

An action such as Trim or Exit is part of a draft. Anthropic states that the repository's agents do not make investment recommendations or execute transactions, and that every output is staged for human sign-off.